`additionalProperties: false` is required on every object in a schema used with Claude API structured outputs, the feature that holds responses or tool inputs to a JSON schema. Setting `additionalProperties` to anything other than `false` is not supported. A conforming object looks like this:

```json
{
  "type": "object",
  "properties": {"location": {"type": "string"}},
  "required": ["location"],
  "additionalProperties": false
}
```